**Q: Seeing `mention_type="peer"` on Claude Code `at_mention` events. What's a peer? I thought only files and folders could show up there.**

The `claude_code.at_mention` OpenTelemetry event, which Claude Code logs when it resolves an `@`-mention in a prompt, covers more than files and folders. Its `mention_type` attribute takes one of five values: `"file"`, `"directory"`, `"agent"`, `"mcp_resource"`, or `"peer"`.

A `"peer"` value tells you that the user mentioned another of their own Claude Code sessions. That value needs Claude Code v2.1.232 or later.

Each event also has a `success` attribute, either `"true"` or `"false"`, recording whether the mention resolved. Grouping by `mention_type` and filtering on `success` shows you which kinds of mentions are failing.